Pasting a marathon's entire timing spreadsheet into a chat message was the first idea of a developer at a race-results company. The agent is supposed to compute age-group rankings, and it would be tidier to hand it the data as a real file.

Claude Managed Agents (beta) can mount a file that was uploaded through the Files API into a session. In the Anthropic C# SDK, the file is listed under `Resources` when the session is created:

```csharp
var session = await client.Beta.Sessions.Create(new()
{
    Agent = agent.ID,
    EnvironmentID = environment.ID,
    Resources = [new BetaManagedAgentsFileResourceParams { FileID = meta.ID }],
});
```

In this snippet `meta.ID` is the ID of the uploaded spreadsheet, while `agent` and `environment` already exist. The upload comes first, since the session refers to the file by that ID. `BetaManagedAgentsFileResourceParams` marks the resource as a file, and `FileID` says which one to mount.